Prompt cache lifetime on the Claude Messages API comes in two lengths, 5 minutes (the default) and 1 hour, and the right one depends on how often the cached prompt prefix is reused. For a prompt sent more often than every 5 minutes, the 5-minute cache is the fit, since it keeps refreshing at no additional charge. For a prompt likely reused less often than every 5 minutes but more often than every hour, the 1-hour cache fits better. It costs extra and is requested like this:

```json
"cache_control": {
  "type": "ephemeral",
  "ttl": "1h"
}
```